**The silent row limit on Infor M3 searches**

Infor M3 searches stop at about 30 rows and give no sign that they have stopped, according to the Claude for Manufacturing plugin's ERP connector file. When a call returns 30 or more rows, the plugin's skills are told to assume that more exist. They narrow the filter by date, item or status and pull again until a page returns fewer rows. The data quality report must then say which data was pulled in slices.